**Q: Some of my jobs are capped by hours and others by a dollar amount. I assume Bonsai's Claude plugin can budget a project either way?**

It can. The projects feature of the Bonsai plugin lets you set budgets in money or in hours. The same feature lets you create projects and manage tasks and due dates. Bonsai's listing in the Claude marketplace offers a money-based example to try: "Start a $5,000 website project for Acme." Bonsai claims that with this feature work stays on schedule and you see a budget running out before it does.